Lena runs operations at a design studio and has built an add-on workflow for Claude that sets up projects. She worries it will stay silent when colleagues word things differently, or show up when nobody wants it.

Anthropic's Complete Guide to Building Skills for Claude calls the check she needs a triggering test, whose goal is to ensure a skill loads at the right times. The skill should trigger on obvious tasks and on paraphrased requests, and stay out of unrelated topics. The guide's sample suite, for a ProjectHub skill, includes:

```
Should trigger:
- "Help me set up a new ProjectHub workspace"
- "I need to create a project in ProjectHub"

Should NOT trigger:
- "What's the weather in San Francisco?"
- "Help me write Python code"
```

Lena writes two such lists in her colleagues' own phrasing and runs each query.